Reviewing a converted electrophoresis run, a genomics analyst named Farid finds a DNA integrity number of 9.5 and asks which measurement it came from.

The instrument-data-to-allotrope skill, in the bio-research plugin of Anthropic's anthropics/knowledge-work-plugins repository, produces Allotrope Simple Model (ASM) output in which calculated values must include traceability through a `data-source-aggregate-document`. The skill's example:

```json
"calculated-data-aggregate-document": {
  "calculated-data-document": [{
    "calculated-data-identifier": "SAMPLE_B1_DIN_001",
    "calculated-data-name": "DNA integrity number",
    "calculated-result": {"value": 9.5, "unit": "(unitless)"},
    "data-source-aggregate-document": {
      "data-source-document": [{
        "data-source-identifier": "SAMPLE_B1_MEASUREMENT",
        "data-source-feature": "electrophoresis trace"
      }]
    }
  }]
}
```

Each `data-source-document` entry gives a `data-source-identifier` and a `data-source-feature`. Here they tell Farid that the number derives from the electrophoresis trace of `SAMPLE_B1_MEASUREMENT`. In this example, the `calculated-data-document` entry also carries a `calculated-data-identifier`, a `calculated-data-name` and a `calculated-result` holding a value and a unit.